**Is there an official way to hook my etoro account up to Claude? I've seen a few things floating around and I'd rather use the one etoro itself puts out.**

Yes. The Claude marketplace lists a connector called etoro, and its listing describes it as the official connector. A connector here is an integration you add to Claude so it can work with an outside account. Once your etoro account is linked, you can explore markets by talking with Claude. The listing carries the tagline "Where Our Collective Intelligence Meets Your Claude" and has an Add to Claude button for setting it up. The connector is read-only, so it is meant for asking questions about your account and the markets, not for trading.